Reviewing a week of automated edits, Aisha wants to know which model made each one. She had hard-coded a model name into her Claude Code logging script, and the record is unreliable whenever a subagent does the work.

Her script is a `PostToolUse` hook, a command that runs after tool calls and receives JSON on stdin. That JSON has a `model` field with the ID of the model in use, such as `"claude-opus-4-8"` or `"claude-opus-4-6[1m]"`. Inside a subagent, the field holds the subagent's model, which is what she needs.

```python
import json, sys

data = json.load(sys.stdin)
with open("/tmp/models.log", "a") as log:
    print(data.get("model"), data.get("tool_name"), file=log)
```

The field is present for events such as `PreToolUse`, `PostToolUse`, `PermissionRequest`, `Stop` and `SubagentStop` on Claude Code v2.1.345 or later.